# Troubleshooting: refusals don't appear among Claude Code API errors

**Symptom.** Developers report that Claude declined a request in Claude Code, but a dashboard built on the OpenTelemetry event `claude_code.api_error` shows nothing for that moment.

**Cause.** `claude_code.api_error` fires when an API request to Claude fails, and it reports details such as `model`, the `error` message, `duration_ms` and `request_id`. A refusal is different. It comes back on a successful response stream with `stop_reason: "refusal"`, and no HTTP error occurs, so the error event stays silent.

**Fix.** Query `claude_code.api_refusal` as well. Claude Code logs it for requests that return that stop reason, with `event.name` equal to `"api_refusal"`.

**If the refusal count then looks too high.** Check `server_fallback_hop`. The API has a server-side model fallback that can retry a refused request on a different model. When that retry already happened, the attribute is `true` and the user never saw that particular refusal. A value of `false` means the request ended in a refusal. If the fallback model refuses too, one turn can produce a `true` event followed by a `false` one, so counting only `false` events avoids counting that turn twice.

**If the user doesn't recognize the request.** Both events carry `query_source`, the subsystem that issued the call. Example values are `"repl_main_thread"`, `"compact"`, and `"agent:custom"`, which marks a user-defined subagent. Both also carry `speed`, which reads `"fast"` if fast mode was active and `"normal"` if it wasn't.